Kwame looks after the build pipelines of a nonprofit. One morning he notices that last night's vulnerability scan ran, yet nothing was uploaded to GitHub's code scanning alerts, and he suspects a broken workflow.

This can be intended behavior of the Claude Security plugin's GitHub Action. A code scanning alert can close because a later scan did not report it again. A scan that missed part of its work could therefore close an alert simply by leaving the finding out. So after some scans whose own records show a gap, the action gives no report to the two steps that find and upload `CLAUDE-SECURITY-RESULTS.sarif`.

The upload step, `github/codeql-action/upload-sarif@v4`, runs only when the report path is not empty, so it is skipped in that case. Kwame opens the job's log, which says why no report was given.